A hardware retailer packs a year of customer reviews into one 300 MB submission to the Batch API and gets an immediate 413. The developer wonders whether a different endpoint would take it.

On the first-party Claude API, request size is capped per endpoint:

| Endpoint | Maximum |
| --- | --- |
| Messages API | 128 MB |
| Token Counting API | 128 MB |
| Batch API | 256 MB |
| Files API | 500 MB |

At 300 MB the submission exceeds the Batch API's 256 MB, and the Messages and Token Counting APIs allow even less. Splitting the reviews into two batch requests of about 150 MB each brings both within the limit. An oversized request fails with 413 `request_too_large`, and on the first-party API Cloudflare returns it before the request reaches the API servers. These numbers describe the first-party API only, not other platforms.